**How do I get the self-hosted version of Claude Managed Agents, and what does it run on?**

*Asked by a platform engineer:* We'd like to run Claude Managed Agents on our own infrastructure. How do we get access, and does it have to be a cluster?

**Answer:** You request access to self-hosted Claude Managed Agents through your Anthropic account team, so contact them first. If you already belong to a Claude Console organization that has access, sign in to the Claude Console at https://platform.claude.com and switch to that organization.

A cluster isn't required. A self-hosted deployment runs either on Kubernetes or on Docker Compose, and each has its own steps for preparing an upgrade.